Agendas and questions for an upcoming meeting can be drawn from the communications that came before it. In Zoom's AI assistant, Claude does this analysis and helps with the drafting, which Anthropic's case study on Zoom describes as making meetings more productive and potentially cutting total meeting time. The Zoom AI Companion feature that provides this is called Meeting Prep.